The only floor plan a small job shop's owner can find is a faded scan, and he wants to know whether a badly read copy could end up as the permanent map behind his daily reports. The floor layout contract in Anthropic's claude-for-manufacturing plugin rules this out.

Each stored layout has a required `Read` header line with one of three values: `clean`, `partial` or `poor`. A `poor` read of the drawing is never saved. The contract's worked example for the Fairview site shows a clean read:

```
- **Read:** clean
```

This header line is separate from the `Read` column in the machine table, which marks each label as `clear` or `unsure`. While no layout section is on file, `daily-production-report` skips the floor view with one line and leaves the rest of the report unchanged.